The operations lead of a materials research lab, Dr. Novak, has been asked whether the lab's researchers are using Claude's product for scientific work. She wants day-by-day activity for each person, kept apart from their ordinary chat or coding use.

The object she needs in the Claude organization Analytics API is `AnalyticsScienceMetrics`. It holds Claude Science activity metrics for a single user on a given day, so each one describes one researcher on one date.

Other products have their own per-user, per-day objects: `AnalyticsChatMetrics` for Claude.ai, `AnalyticsClaudeCodeMetrics` for Claude Code, and `AnalyticsDesignMetrics` for Claude Design. Because Claude Science has a separate object, Dr. Novak can chart it by itself, reading `AnalyticsScienceMetrics` for each researcher and each day she wants to cover.